An online store audits thousands of product descriptions with an agent that writes a program to split up the job. The developer watches the main event feed, sees workers start and stop, and can't find the instructions each worker was given.

This is how a workflow run appears in Claude Managed Agents (beta). A run is the server executing a program written by the primary thread's agent, and it creates session threads. The primary stream, `/v1/sessions/{session_id}/events/stream`, receives:

* `session.thread_created` for each run thread, carrying the run's `workflow_run_id`
* each thread's `session.thread_status_running`, `session.thread_status_idle` and `session.thread_status_terminated`
* `workflow_run.*` events
* cross-posted tool calls that need your client, as with any child thread

The prompt is the piece that isn't there. It's an `agent.thread_message_received` event that stays on the run thread's own stream, `/v1/sessions/{session_id}/threads/{thread_id}/stream`, so the developer has to read that thread's events to see it.